**From a checkbox to audit log entries on Claude Platform**

Anthropic's calls to your key start appearing in your cloud provider's audit log once the key takes effect for a workspace. To get there, open the Claude Console's Data retention page, select the workspace from the top dropdown menu, set the key under **Encryption key**, and press **Save**. A checkbox asks you to confirm having read the CMEK documentation before **Confirm**, and **Workspace settings updated.** appears afterward. This is the irreversible attach step for customer-managed encryption keys (CMEK).